Thinking, where Claude works on a problem before answering, is supported by thirteen Claude 5.x models on Claude Platform. Fable: `claude-fable-5-2`, `claude-fable-5-1`, `claude-fable-5`. Mythos: `claude-mythos-5-2`, `claude-mythos-5-1`, `claude-mythos-5`. Opus: `claude-opus-5-6`, `claude-opus-5-5`, `claude-opus-5`. Sonnet: `claude-sonnet-5-6`, `claude-sonnet-5-5`, `claude-sonnet-5`. The Haiku entry is `claude-haiku-5-5`. In addition, `claude-mythos-preview` supports thinking.